**Q: What happens to a tool call if sec-default's own permission hook throws an error partway through?**

In Claude Code, the sec-default mod's `tool.check` hook has a `.catch` for that case, and it answers from the one run of the chain it can read. If no plugin the person installed rewrote the verdict, the verdict stands, and that includes a verdict one of their plugins tightened. If one of their plugins did rewrite it, or if the run rejected, the call is refused. That refusal is worded by sec-default itself rather than by the engine, since the rules and hooks were never consulted.